**Persistence and resume code under preserved thinking**

Persistence and resume code is anything that re-reads a conversation from a store and re-renders it for the next Claude API request. It can touch the `system` prompt, the `tools` array or the `messages` array, the three parts that a replayed `thinking` block must match on models with preserved thinking, such as Claude Sonnet 5.5. For that reason a preserved-thinking migration includes it. Process restarts and deploys belong in scope on the same grounds.